Over a semester, a curriculum developer named Noor has pasted every detail of her process into one file, and the essential steps for Claude are now buried among long background notes. The file is `SKILL.md`, the main file of her skill.

Anthropic's "The Complete Guide to Building Skills for Claude" advises using progressive disclosure here: keep `SKILL.md` focused on core instructions, move detailed documentation to the `references/` folder, and link to it. The guide describes progressive disclosure as a three-level system whose first level is the frontmatter metadata, which gives Claude enough to know when to use a skill without loading all of it into context.

Part of the guide's sample folder layout shows where the detail goes:

```
your-skill-name/
├── SKILL.md
├── references/
│   ├── api-guide.md
│   └── examples/
```

Noor leaves her steps in `SKILL.md`, moves the background into `references/`, and links to each file.